**Q: Our token endpoint rejected Claude Tag's grant. I asked Claude why, and it only says the request failed. Where's the real reason?**

It's on your authorization server. When your server refuses the JWT bearer grant that Claude Tag sends, the server's own error holds the explanation, and Claude sees only that the request didn't succeed. Asking Claude for more detail won't surface it. Of a standard OAuth 2.0 error response, such as `400` with `{"error": "invalid_grant"}`, only the `error` code is read, and `error_description` is never shown to anyone. Have your server log its reason for each refusal, then read those logs for the failed grant.